**Q: I assumed Salesforce and Morningstar were first added to Claude with the Claude for Financial Advisors release. True?**

A: No, both were already there. A connector lets Claude access an outside system, and Claude had a set of them before Anthropic released Claude for Financial Advisors. The ones already available included Microsoft 365, Salesforce, DocuSign, Box, S&P Global and Morningstar, and Anthropic noted that there were more. The release added new connectors aimed at advisors, such as Charles Schwab, Orion, Wealthbox and Vanguard, and these joined the existing group.